**What is the sector-overview skill in Anthropic's financial services repo for?**

The sector-overview skill belongs to the market-researcher agent plugin in Anthropic's GitHub repository anthropics/financial-services. It produces comprehensive industry and sector landscape reports, and those reports cover four areas: market dynamics, competitive positioning, key players and thematic trends. Its description lists four intended uses, which are client requests, sector initiations, thematic research pieces and internal knowledge building. The repository's README says its agents draft analyst work product for review by a qualified professional and do not make investment recommendations, so a sector report from this skill is a draft staged for human sign-off.